Programmatic checks over the full set, Tier 1 of a case-set audit for a Claude API eval, take the form of a short script that loads every case. It reports the exact- and near-duplicate rate, label or category balance, the distributions of prompt length and expected-answer length, schema validity with missing-field counts, and obviously malformed rows. The script is cheap and exhaustive, and it catches skew, duplicates, truncation and broken rows whatever the set size.